**My OAuth server normally pairs each access token with a refresh token so clients stay connected. I assume Claude Managed Agents needs one too, or the agent gets cut off?**

It doesn't, and you shouldn't issue one. With workload authorization grants (the beta, request-only Claude Managed Agents feature where Anthropic sends your token endpoint a short-lived JWT identifying the agent), renewal works differently: Anthropic signs a fresh grant to get a new access token. Your authorization server verifies that grant and responds as it did the first time. Leave the refresh token out of the response, and include `expires_in` so that Anthropic can renew ahead of expiry.